Marcus, a controller, repeats the same rules to Claude every month: cite each number, use our threshold, never guess. He can write them once as the instructions of a Claude project, which every chat started in that project uses. An example for variance review reads:

```
Use only numbers from the files in this project or from our connected ledger, and give the export row or account for each figure. A variance is material when it is over 10% or $10,000. A positive variance on an expense line is unfavorable. Follow the order in commentary-template.docx.

If something you need isn't available, say so instead of estimating. Do not post anything to the ledger, and do not give tax or audit advice.
```

Marcus copies this in and changes the details, such as the materiality threshold and template name, to match his team.